Ravi is building a homework helper and wants Claude to look up computed answers instead of working from memory. He has started sketching classes for nested response fields. The Claude Cookbook recipe "Using the Wolfram Alpha LLM API as a tool with Claude" (published April 3, 2024, Python SDK, `claude-haiku-5-5`) makes that work unnecessary. Its `wolfram_alpha` tool returns one plain-text string, taken straight from the HTTP response:

```python
response = requests.get(url, timeout=30)
if response.status_code == 200:
    return response.text
```

Inside the string, labels do the organizing. In the recipe's population example, "Query:" repeats the question, "Input interpretation:" shows how Wolfram Alpha read it, and "Result:" holds the ranking. Topic sections such as "Names:" and "Demographics:" follow. Ravi can hand the whole string to Claude as the `content` of a `tool_result` block, the message part that carries a tool's output.